Programmatic tool calling trades many model samples for one script. On the Claude API, when a run of tool calls needs no reasoning between the steps, the model writes a script that makes all of them, and it is not sampled again until that script has finished. The feature has a fixed overhead, which limits where it pays off. A job made of a few small calls gains little, and so does a sequence in which each call depends on reading the previous result.